**"Authentication to … failed" or "Access denied" from GitLab**

Either opening phrase, in an error from a GitLab-synced plugin marketplace in a Claude Team or Enterprise organization, points to the token. It may have expired, someone may have revoked it, or it may lack one of the scopes or roles that the marketplace setup requires. Generate a replacement token that has them, open the GitLab configuration, and enter the new value under Edit > Access token.